SciSpace, according to its Claude marketplace listing, gives Claude access to more than 280 million scholarly papers. The collection holds three kinds of work: peer-reviewed journal articles, conference papers and preprints. Its subjects span medicine, biology, chemistry, engineering, computer science, physics, social sciences and the humanities. The listing advises using SciSpace when the user needs academic sources and citations rather than web pages.